# Worked example: testing a newly managed laptop on Claude for Government

Priya, an IT administrator, has pushed her agency's Claude for Government settings to a laptop as device policy and wants to see whether Claude Desktop picked them up.

She opens the app. The screen shows **Sign in with your organization**, and the claude.ai option is hidden, which is what a properly managed device displays. To see the configuration that the app actually loaded, she gets a diagnostic report from the Help menu.

Her test account already has a seat tier, so she signs in with it and sends a short message. Three signs tell her that the setup works. Claude answers, the model picker lists the models for that test user, and the banner that she set earlier on the web portal's Config page shows in the app.

A colleague on another computer then reports that Claude Desktop asks to apply settings each time it starts. Priya tells him to check the Gateway base URL and to select Allow only if it is on the agency's Claude for Government host. To end the prompt for the whole fleet, she arranges to deliver the bootstrap address, the address that directs the app to Claude for Government, machine-wide.

Returning to the laptop after a long break, she finds the message "Your session has expired". She does not treat it as a fault, because the message follows the idle timeout that her agency's tenant sets. One more sign-in reconnects the app.